`ant beta:agents create` is the CLI command that creates an agent in Claude Managed Agents (beta). Python uses `client.beta.agents.create(...)` for the same job, and curl uses `POST /v1/agents`. One call is enough, because the server persists the agent and versions it. A Claude Agent SDK program constructs `ClaudeAgentOptions(...)` (`options` in TypeScript) again for each run. Any update that changes a managed agent produces a new version, and pinning sessions to a particular version lets you promote or roll back with no deploy.